Mei runs a gardening advice service built on the Claude API. She wants search results to come only from two horticulture sites that she trusts. She also has a list of spammy sites she dislikes, and she planned to send both lists in one tool definition.

The web search tool `web_search_20250305` in the beta Messages endpoint offers two domain filters, but they cannot be used together. When `allowed_domains` is provided, only those domains are included in results. When `blocked_domains` is provided, those domains never appear in results. Each is an optional array of strings.

Mei's goal fits `allowed_domains`, since anything outside her two sites is already excluded:

```json
{
  "type": "web_search_20250305",
  "name": "web_search",
  "allowed_domains": ["example.org", "example.edu"]
}
```

If she later prefers broad results minus the spam sites, she removes `allowed_domains` and supplies `blocked_domains` instead.